Screenwriting software calls for several kinds of mouse press, and a developer automating it has written a separate parser for each. All of them demand a position, so the executor crashes whenever a click request comes without one.

A single parser is enough for Claude's `computer_toolset_20260801` computer use toolset. Its five click members, `left_click`, `right_click`, `middle_click`, `double_click` and `triple_click`, accept identical input: an optional `coordinate` of `[x, y]` and an optional `text` that lists modifier keys to hold during the click. A click with no `coordinate` happens wherever the cursor currently is. The `scroll` member treats a missing `coordinate` the same way.

```json
{
  "type": "tool_use",
  "id": "toolu_...",
  "name": "triple_click",
  "toolset_name": "computer",
  "input": {}
}
```

For this block the executor leaves the pointer in place and clicks three times. When `coordinate` is present, it clicks at that point in screenshot pixels.